**Catching up on email, calendar and threads by speaking to Claude**

A user can ask Claude aloud to catch them up on email, check the calendar before a meeting, summarize a thread or search the web, all without leaving the conversation. Some results may not appear on screen, and a request that involves several tools at the same time can take slightly longer. Plan rules apply just as in text chat, so Free users are limited to a single connection while paid plans allow more. Services like Gmail, Google Calendar, Google Docs, and Slack are reached this way as connected tools in voice mode.